**The new-arrivals list went silent**

A public library's website shows book blurbs written by an agent. The blurbs stopped, and the developer's habit of waiting for things to recover hasn't helped.

The agent runs through an `anthropic_beta_deployment` managed by the Anthropic Terraform provider. When a run fails in a way that retrying won't fix, for example because the deployment's environment or vault was archived or deleted, the API pauses the deployment.

Two attributes tell the story. The read-only `status` shows `paused`, and `paused_reason` holds the reason. Since `status` is read-only, it can't be set in the configuration, and Terraform doesn't resume a paused deployment.

Work in this order: read `paused_reason`, fix the cause that it reports, and then unpause the deployment yourself.